**A colleague says a second Terraform apply fixes any EFS setup failure. True?**

Only for one kind of failure. When the first apply for Enterprise Frontier Safeguards (EFS, beta) customer-owned storage on Amazon S3 breaks partway, running the same apply again creates whatever is still missing.

It does nothing for a name conflict. If a different AWS account already has a bucket with the name that you entered, Terraform creates nothing, and a repeat apply doesn't help. That case needs you to delete the storage destination, connect a new one with another bucket name, and apply with the commands that the **Connect storage** dialog gives for it.